The daily horoscope generator of an entertainment site, written in Java, has a bug report: the developer passed `contentBlock.text()` straight to the output and did not get the sentence that Claude wrote.

In the Anthropic Java SDK, two different `text()` calls stand between a response and its words. A `Message` holds a set of content blocks, reached with `message.content()`. On each one, `contentBlock.text()` is combined with `ifPresent`, so the lambda runs only for blocks that hold a text block. Inside the lambda, `textBlock.text()` supplies the text itself.

```java
Message message = client.messages().create(params);

message.content().forEach(contentBlock ->
    contentBlock.text().ifPresent(textBlock -> IO.println(textBlock.text())));
```

The first call selects the text block, and the second reads what it says. `IO.println` belongs to the JDK 25 style of Anthropic's examples. On an earlier JDK, `System.out.println` takes its place and the SDK calls remain identical.